**Pull request description: drop our httpx poll loop and read Claude Managed Agents events through the Python SDK**

*Summary.* This change deletes the code that fetched session events with raw `httpx` calls. The live view now uses `client.beta.sessions.events.stream()`, and the history page uses `client.beta.sessions.events.list()`. Both methods are in the SDK's beta namespace.

*Why.* The old loop built its client like this and treated the number as a limit on the whole request:

```python
http = httpx.Client(timeout=httpx.Timeout(120))
```

That value is a per-chunk read timeout. Each arriving byte resets it, so a response that trickles in can block the call indefinitely. Heartbeats, a wedged chunked-encoding body and a misbehaving proxy can all produce such a trickle. Switching libraries would not help, since `timeout=(5, 60)` in `requests` behaves the same way.

*Alternative considered.* We could have kept raw HTTP and built the missing deadline ourselves, because neither `httpx` nor `requests` ships a total wall-clock timeout. That means tracking `time.monotonic()` at the loop level and cancelling any request that exceeds its time budget, using a watchdog thread or `asyncio.wait_for()` around async httpx. The two SDK methods handle timeout and retry sanely and are the preferred route, so we took them.

*Note for reviewers.* The deleted code had a comment calling `GET /v1/sessions/{id}/events` a long-poll. It is a plain paginated GET that returns immediately, with query parameters `page` and `limit` (default 1000). A hang after the headers on that endpoint likely means the request went to `/events/stream` by mistake, or the server stalled. We report such a hang and do not try to fix it with client configuration.